# Record-only mode and the models that lack it

Preserved thinking on the Claude API lets a client replay the `thinking` blocks of earlier turns. A block's `signature` records the conversation that preceded it, and the *prefix check* compares that record with the history in the new request. Editing an earlier message makes the check fail. The request field `prefix_mismatch_behavior` controls the consequence: `"error"` rejects the request, and `"drop_block"` discards the affected blocks and continues.

A third outcome can appear when the field is unset. In *record-only mode* the request goes through and the failure is listed as a `thinking_mismatch_allowed` entry. Claude Haiku 5.5 showed all three outcomes on 2026-10-14: a 400 under `"error"`, a `prefix_binding_mismatch` drop under `"drop_block"`, and `thinking_mismatch_allowed` with no value set. Its predecessor, Claude Haiku 4.5, has no prefix check, so history-editing code that worked on Claude Haiku 4.5 may break after the upgrade.

Claude Fable 5.2 and Claude Mythos 5.2 offer no record-only mode. An unset field turns a failed check into a 400 for every account, and only `"drop_block"` lets such a request succeed. This is their one departure from the prefix-check rules of Claude Fable 5.1, where an unset field may produce a 400 but is not sure to. A test of Claude Fable 5.2 on the Claude API on 2026-11-25 agreed: the edited history returned 400 under `"error"` and with the field unset, regardless of whether the beta header was present, and `"drop_block"` produced a `prefix_binding_mismatch` drop.

Enforcement on every account covers four models in total. Claude Opus 5.6 and Claude Sonnet 5.6 join Claude Fable 5.2 and Claude Mythos 5.2, although for the two 5.6 models the behavior has not yet been observed directly.